**Q: Our support bot should remember how each customer likes to be contacted and skip the small talk. How do I steer what gets remembered?**

Say so in your prompt. The Claude API memory tool's `tools` entry, `{"type": "memory_20250818", "name": "memory"}`, is its entire configuration, so guidance about content goes in the text you send. The pattern is "Only write down information relevant to \<topic> in your memory system." In the Python SDK:

```python
import anthropic

client = anthropic.Anthropic()

message = client.messages.create(
    model="claude-opus-5-6",
    max_tokens=2048,
    messages=[
        {
            "role": "user",
            "content": "Only write down information relevant to customer contact preferences in your memory system. Help me respond to this customer service ticket.",
        }
    ],
    tools=[{"type": "memory_20250818", "name": "memory"}],
)
```

Your application still has to run the file operations that Claude requests.